The StockPilot `forecasting` skill justifies its forecaster subagent by context isolation. Spotting seasonality and promo effects requires the full 90-day sales history, which is about 90 rows for each SKU involved. Loaded into the main agent's context, those rows would crowd out the rest of the task. A subagent has its own context window, so it can do the analysis there and hand back only a small JSON result. The skill is part of Workshop W5 at Code with Claude 2026.